**Paywall Builder agent (RevenueCat plugin)**

Paywall Builder is a specialized agent in the RevenueCat plugin for Claude Code, the plugin for managing a RevenueCat in-app purchase backend. The agent creates styled paywalls that are integrated with the app's design system. It is one of three agents the plugin includes for more involved tasks, alongside Project Bootstrap and Troubleshooting.